`tool_use_id` on a `user.tool_result` event, which is valid only on `self_hosted` Claude Managed Agents environments (beta, Claude API), is the id of the matching `agent.tool_use` event and is 1 to 128 characters long. The id can be found in the `stop_reason.event_ids` field of the last `session.status_idle` event. A session with `async_tools` enabled may never enter the idle state, so its client should watch for `agent.tool_use` events and not session status.